The Package Tracking Watcher is an example listener, meaning an event-driven TypeScript script, in the Claude Agent SDK email agent demo. Located at `agent/custom_scripts/listeners/package-tracking.ts`, it alerts the user when package tracking emails arrive. Its logic consists of string matching and regular expressions, and it never calls `context.callAgent`, the method that listeners use to prompt Claude.

```typescript
export const config: ListenerConfig = {
  id: "package_tracking",
  name: "Package Tracking Watcher",
  description: "Alerts when package tracking emails arrive",
  enabled: true,
  event: "email_received"
};
```